The "Do-not-expose list" is one of three parts of the build plan from WebMCP Evaluator, a Claude marketplace plugin that reviews a single public HTTPS page for use by AI agents. It names the actions that agents must not be given. The plugin's listing offers three examples of such actions: payment, ordering, or anything irreversible. The other two parts of the plan deal with registered tools and recommended tools.